**What's a "destination" in Claude's OpenTelemetry setup, and what do I need on hand to make one?**

A destination is the configuration that your organization adds in order to receive OpenTelemetry spans from the Claude API. It gives the API two pieces of information: the OTLP (OpenTelemetry Protocol) endpoint of your observability platform, and how to authenticate with that endpoint. Have the endpoint's credentials ready before you begin. An API key for your observability platform is one example. With the destination in place, the Claude API knows where to deliver the spans for model requests and for the tool uses that it runs.